**Decision guide: should a human approve each round of an eval hill-climb?**

An eval hill-climbing loop (the `/claude-api hillclimb` workflow) edits a Claude-powered app once per round and reruns a fixed eval to see whether the edit helped. Whether a person sees each edit before it runs is settled in the plan, ahead of round one.

*Let the loop apply changes.* This is the default. The change goes in, the eval runs, and the owner reviews the result afterward.

*Approve each diff first.* Here the loop shows the round's diff and waits for a yes or no before running. Choose this when the artifact under edit is any of the following:

- customer-facing copy
- legal, medical or regulated content
- anything the owner has said a human must own

The loop's state file, `_state.json`, records the choice:

```json
{ "approve_each_round": true }
```

A value of `false` keeps the default behavior.

Two other records support review under either mode. The plan's scope table lists files and knobs under "will change" and "won't touch," which makes the permitted territory obvious before any edit happens. Each round also gets its own folder (`v1/`, `v2/` and so on) in the working directory. That folder holds `change.md`, the analyzer's account of what changed and why, and `change.patch`, the diff that was actually applied to the codebase. The round's `results.jsonl`, `summary.json` and `traces/<id>_rep<k>.json` sit beside them, so an owner who reviews after the fact can read the edit next to its effect.